A podcast network's Python worker can already list the tools on its internal Model Context Protocol (MCP) server, such as episode lookup and transcript search. What it holds are descriptions, and the developer needs something the worker can execute when the agent calls.

For Claude Managed Agents (beta) self-hosted sandboxes, the Anthropic Python SDK supplies `async_mcp_tool`, which takes a listed tool and the open MCP session and returns a runnable tool:

```python
from anthropic.lib.tools.agent_toolset import beta_agent_toolset_20260401
from anthropic.lib.tools.mcp import async_mcp_tool

listed = await mcp_session.list_tools()
mcp_tools = [async_mcp_tool(tool, mcp_session) for tool in listed.tools]
```

The `tools` factory passed to `EnvironmentWorker`, the SDK's worker class, returns these beside the built-in toolset:

```python
tools=lambda env: [*beta_agent_toolset_20260401(env), *mcp_tools]
```

The same tools must also be declared on the agent as `custom` entries.